When legacy support is required in an Electron app that uses Zoom's Meeting SDK, deprecated modules should sit behind adapter interfaces; otherwise, new code should not take a dependency on them. Webinar modules and some setting-related modules are among the several areas where the crawled API reference marks deprecations. Both the observation and the advice appear on the "Deprecated and Contradictions" troubleshooting page of the Zoom plugin for Claude.